The Wrapper API Reference is a document in the Zoom plugin, a partner-built Claude plugin kept in Anthropic's knowledge-work-plugins repository on GitHub. It describes the Zoom Meeting SDK React Native package in four parts: the init config, the list of methods, highlights of the join config and highlights of the start config. The file sits at this path in the repository:

```
partner-built/zoom-plugin/skills/meeting-sdk/react-native/references/wrapper-api.md
```